# How to continue a Cowork task in Claude Code on your computer

Use these steps when you have a Cowork task and want further work to run only on your own machine. Where chat and Cowork are combined in Claude, meaning the message box has no separate **Chat** and **Cowork** options, tasks begun in a conversation go to the cloud. The place for new work that runs only on your computer is Claude Code in the Claude Desktop app.

## Check whether you need to move

A Cowork task that ran on your computer earlier has not been relocated. It stays on that computer so you can finish it, and it shows a banner saying it runs only there. One exception applies to Enterprise plans: these tasks open read-only if an admin turns off Cowork for your role or your organization.

## Bring the task across

1. In Cowork, open the task and select **Download task data**.
2. Unzip what you downloaded.
3. Open the unzipped folder in Claude Code in the desktop app.
4. Run this command to pick up with your context:

```
/port-task-data
```

The order matters, because the command is run in Claude Code after the downloaded folder is open there.

## Keep a copy of everything

The steps above handle one task at a time. The Claude Desktop home may also show a card about tasks that stayed on your computer. If you see that card, select **Export Cowork data** to keep a copy of everything.